**Isn't `mcp-proxy` already the proxy? Why would my MCP tunnel need a second one?**

*The Claude Enterprise MCP tunnel stack ships with something called `mcp-proxy`, so I figured that's how it gets out of our network.*

Those are two separate proxies. `mcp-proxy` is the tunnel stack's own proxy. A forward proxy belongs to your network and handles outbound HTTP connections. Two parts of the stack, the setup component and the tunnel client, can send their connections to Anthropic through your network's HTTP forward proxy. This works even when that forward proxy intercepts TLS.